**Q: How does tres-tx-story know whether a label will fit on its arrow, and what happens when it doesn't?**

The `tres-tx-story` skill in the TRES Finance plugin for Claude Code estimates the fit by counting characters. It builds the label as `label = amount + " " + symbol` and multiplies the character count by 7 to get a pixel width. The available space is the arrow's x-span minus a 20px safety margin. The skill sets a maximum of 13 characters for the left gap (wallet to contract, a 112px span) and 11 characters for the right gap (contract to wallet, a 96px span). When a label is too wide, its amount is abbreviated to 1 significant figure. If it still does not fit, only the symbol is shown.